A Claude API request that succeeds is not proof that a tool's sample inputs are valid. The usual outcome for a sample that breaks the tool's `input_schema` is a 400 error, but there are cases, such as a schema using `pattern`, where no check happens and Claude is shown the faulty sample. For that reason developers should run their own schema validation on each object they place in the tool definition's `input_examples` array, since all of them are required to match the schema.